**`next_page` and the full nightly plugin listing**

`next_page` tells a Plugins API client whether more results remain, and `null` marks the end. A nightly security inventory for a Claude Enterprise organization keeps paging until then:

```http
GET /v1/organizations/plugins?limit=100
```

From each listed plugin it reads `reach` (how far the served version reaches on members' machines and beyond) and `content_scan` (the scan result). Every run covers every plugin. `updated_at` can miss changes, and a plugin removed by a Git synchronization or an account deletion vanishes without an event.